**Follow-up questions without re-sending history (Claude Agent SDK, Python)**

A follow-up such as "What about $90?" only makes sense if the agent recalls the previous turn. Within one running process, that recall needs no message list passed back in: read each turn's stream to the end, then send the next message through the same connection. Nothing is kept once the process exits. The object that carries this in-memory conversation is one `ClaudeSDKClient` whose context remains open across repeated `.query()` calls.

```python
async def chat(options, prompts):  # options: ClaudeAgentOptions
    async with ClaudeSDKClient(options=options) as client:
        for prompt in prompts:
            await client.query(prompt)
            events = [m async for m in client.receive_response()]
            print(events[-1].result)
```